**"SSH host key verification failed" under View details in Claude Desktop**

A Claude Desktop user may get a "Couldn't connect to" message when starting an SSH remote session, then open **View details** and read "SSH host key verification failed". On a device that connects with the OpenSSH client, this is what appears when `ssh` has turned down a host because it couldn't verify the key. One configuration that produces it is `StrictHostKeyChecking yes` applying to that host, for example from the system-wide `/etc/ssh/ssh_config`.